**Q: Claude Code handed back a change without running my tests, and it skipped one of the relevant files. Which setting addresses that?**

Raise the effort level, the setting that controls how much work Claude does on your request. Lydia Hallie of the Claude Code team recommends a higher level when Claude got something wrong by skipping a file, not running the tests, or not double-checking its work. Her July 7, 2026 article "Choosing a Claude model and effort level in Claude Code" groups these failures under "Claude didn't try hard enough." She notes that the advice is most relevant if you had selected an effort level below the model's default, so check what yours is set to.